Three tickets on a release manager's board look routine to her. One adds a supplier the company has never used, one opens the service in Brazil, and one moves a feature from beta to GA (general availability). All three turn up on legal's morning list, and she wants to know why.

Each matches a privacy trigger of the launch-watcher agent, part of the product-legal plugin in Anthropic's claude-for-legal repository. The agent flags tickets that name third-party vendors not on the approved list, which catches the first. It flags country names, because they signal jurisdictional expansion, which catches the second. It also flags "beta" to "GA" transitions, on the grounds that commitments change at that point. These checks apply in addition to the patterns in the company's risk calibration table.